When an admin takes away access to the default model on Bedrock or Vertex AI, the session no longer has to fail: it moves to an older model of the same tier that is still available, and the titles and summaries of sessions follow that fallback. For up to a day, the start-up checks on those providers also remember which models the account cannot use, so they are not tested again at each launch. Both improvements arrived in Claude Code 2.1.285.